A developer at a small health-tech company is writing an internal note on a plugin that masks personal details in text and later puts them back. To describe it accurately for teammates, he needs the exact names of the operations it exposes.

The plugin is Redacta, listed on the Claude marketplace, and it provides three tools:

```
redact
reinstate
self_check
```

Redacta's listing gives these names without individual descriptions or parameters. It does describe what the plugin does as a whole: it replaces patient identifiers and personally identifiable information (PII) with labelled tokens, and the change is fully reversible via a token map. In his note, the developer can list `redact`, `reinstate` and `self_check` as Redacta's tools, spelled in lower case and with an underscore in the third name.